A librarian's cataloguing app names stored notes after book titles pasted from many places. Some titles have accented letters, some carry invisible characters from the copy and paste, and a few are very long. Hana, the app's developer, needs a cleanup step before renaming.

The beta Update a Memory endpoint on Amazon Bedrock renames a memory, a text document in a memory store, through its `path` parameter, and that value has character and size rules. It must be in Unicode Normalization Form C (NFC), so Hana normalizes accented titles first. It can't contain control characters, format characters, or the line and paragraph separators U+2028 and U+2029, so she strips those. Its minimum length is 2, and it can be at most 1,024 bytes long, so she measures long titles in bytes after adding the leading `/` that every path needs.